**How an MCP server asks for roots, sampling or elicitation**

Suppose a Model Context Protocol (MCP) server needs the client to handle `elicitation/create`, `sampling/createMessage` or `roots/list`. Under the 2026-07-28 specification it cannot start a separate request of its own toward the client for any of these. The request has to travel in the server's response to a request that the client made, after which the client retries with the answer. This rule is written at MUST level, and the mechanism it requires is named Multi Round-Trip Requests (MRTR).